`limit` and `page` are the two optional pagination query parameters of List Spend Limits (`GET /v1/organizations/spend_limits`), a beta Claude API endpoint. `limit` sets the maximum number of spend limits per page, from 1 to 1000, and defaults to 20. `page` takes an opaque cursor copied from the `next_page` field of a previous response. Each response has a `data` array of spend limits and `next_page`, a string or null.

```bash
curl 'https://api.anthropic.com/v1/organizations/spend_limits?limit=100' \
    -H 'anthropic-version: 2026-10-21' \
    -H 'anthropic-beta: spend-limit-reads-2026-09-26' \
    -H "Authorization: Bearer $ANTHROPIC_API_KEY"
```